**Claude plugin**

A Claude plugin is a folder that packages skills, MCP (Model Context Protocol) connectors, commands, and agents so that people add them together. Any combination of those components is allowed, so one plugin might hold only skills while another pairs a connector with a command. The folder is identified by a manifest file at `.claude-plugin/plugin.json`, and the component directories, such as `skills/` and `commands/`, sit beside the `.claude-plugin/` folder.